A 50% reduction in time spent in stand-up meetings is one outcome reported in Anthropic's LaunchNotes case study. Engineering teams reached it through updates that were both automated and personalized. The product delivering those updates was Graph, the developer productivity tool from LaunchNotes that has Claude in Amazon Bedrock as its foundation.